A looping agent hammers a blocked host for hours with very long URLs, and the person who looks after storage on the sandbox host fears a full disk.

The openshell-policy reference in anthropics/claude-quickstarts caps its denial files, `state/denied/<profile>/<session>.jsonl`, in two ways. A line over 2,000 characters keeps its head and its tail and is marked `truncated`. The tail matters because the OpenShell supervisor's reason for the denial comes last. A session's file also stops at 5 MB, with a last record marked `full`.

The limits exist because denials cost an agent nothing to make, and the ledger, which records decisions and stops, shares the same disk. Someone reading a file that ends in a `full` record should know that the session's later denials were not written there.